A reviewer reading a proposed policy redline should be able to see what was removed, what was added and the reason for each edit. Deletions are wrapped in double tildes, as in `~~struck text~~`, while insertions are set in bold. Beside every edit sits a `[Change: ...]` comment that names the rule behind it, gives the citation and identifies the gap being closed. These are the markup conventions of the policy-redraft skill in the regulatory-legal plugin of Anthropic's claude-for-legal repository.